**Do I paste the full `s3://...` URL as the bucket name? Any naming rules I'll trip over?**

Leave the prefix off. In the Claude API's Create External Storage request (beta, `anthropic-beta: efs-2026-10-01`), `provider_config.bucket_name` is the bare name, with no `s3://` for Amazon S3 and no `gs://` for Google Cloud Storage. For `s3://acme-safety-retention` you send:

```json
"bucket_name": "acme-safety-retention"
```

Both providers share the same basic rules. The name is 3 to 63 characters long, uses only lower-case letters, digits and hyphens, and both starts and ends with a letter or digit. That rules out upper-case letters, dots, underscores, and a leading or trailing hyphen.

Google Cloud Storage names carry two extra restrictions: they can't start with `goog`, and they can't contain `google` anywhere.